**Q:** Besides someone clicking Cancel, what on the customer's side produces `access_denied` in Claude linked billing?

**A:** In Claude Platform OAuth linked billing (beta), clicking **Cancel** on an approval screen is one trigger. Another is an approval page with no organization to offer, followed by the person clicking the button that returns to your app. The page is empty when:

* the person holds neither the Admin nor the Billing role in any Claude organization
* your app is live and their only organization is the one that owns it
* the user profile you sent is linked to an organization they can't approve for (you might get `user_profile_already_linked` instead)
* their only organizations are of a kind that can't link